Logging each request through a callback on a custom HTTP client, or asking a low-level call for the bare response object, both put HTTP objects from the `anthropic` Python SDK into application code. In 1.x those objects belong to `httpx2`, the API-compatible `httpx` fork, with identical attributes. The callback case is the `request` and `response` arguments of `http_client` event hooks. The low-level case is `cast_to=httpx.Response` on `client.get`, `client.post` and similar methods, where the type is now `httpx2.Response`.